**Q: Got a 500 `api_error` from the Claude API. What should I do, and where do I look if it keeps happening?**

Retry it first. A 500 Internal Server Error, error type `api_error`, comes from either a temporary Anthropic service issue or a bug in API processing. It is a retryable error, and the right pattern is exponential backoff, where each wait is longer than the one before. If you use an Anthropic SDK, that already happens: the SDKs retry 5xx errors automatically, with a default of `max_retries=2`.

Should the 500s persist after retrying, check [status.anthropic.com](https://status.anthropic.com). Compare this with a 400 `invalid_request_error`, which points to an invalid request format or parameters and isn't retryable.